**There's an outside catalog of plugins I'd like to browse. Since Claude for Government has no public marketplace, is that impossible in Claude Desktop?**

Not necessarily. A plugin marketplace is a catalog of plugins from another source, and Claude Desktop can add one if your administrators have given users that permission. When they have, go to **Plugins** and select **Add > Add marketplace**.

Adding it does not guarantee it will load. Whether the marketplace can be downloaded depends on two things outside your control: your agency's network and the settings your administrators have chosen. If the permission isn't granted, this route isn't open to you.